A process that waits on the Compliance API Activity Feed for a Claude Enterprise plugin's content scan hears nothing if the scan ends `errored`. It does get an event for a scan that finishes with `status: completed`, regardless of the `assessment`. Do not pass that event's `plugin_version` value to the Plugins API as a version ID: it is not one, and plugin versions have no matching field. The event is named `claude_plugin_security_scan_completed`.